**Will updating a Claude API user profile reset its access type?**

*I want to edit some metadata, but I'm worried that leaving out `access_type` puts it back to a default. And what values does it take if I do want to change it?*

Leaving it out is safe. On the Claude API's beta Update User Profile endpoint, `POST /v1/user_profiles/{user_profile_id}`, `access_type` is an optional body parameter, and omitting it keeps the stored access type unchanged. When it is present, it replaces the stored access type. The parameter's type is `"application"`, `"passthrough"` or null.

To switch a profile to passthrough, send this body:

```json
{
  "access_type": "passthrough"
}
```

The `BetaUserProfile` object in the response includes an `access_type` field.